**Q: I'm not a developer, I just chat on Claude.ai and sometimes use Claude Cowork. I heard about "preserved thinking." Is there a setting I have to update?**

There's nothing for you to change. Claude.ai, Claude Cowork, and Claude Code all handle thinking blocks on your behalf. A thinking block is the encrypted record of the reasoning Claude may produce while working on a reply.

Preserved thinking is a check in the Messages API that returns an error when the system prompt, tools, or messages ahead of a thinking block have been modified. The people who may need to adjust are developers whose own API integrations rewrite earlier turns mid-conversation, for example by compacting context or changing tools.